`of(String)` is a factory method on each enum-like class in the Anthropic Java SDK, including `Model` and `AnthropicBeta`. These classes are not closed Java `enum` types, so the method accepts any string. That makes it possible to use a model or beta header that was released after the installed SDK version. The strings below are placeholders for such new values:

```java
import com.anthropic.models.beta.AnthropicBeta;
import com.anthropic.models.messages.Model;

Model model = Model.of("some-new-model");
AnthropicBeta beta = AnthropicBeta.of("some-new-beta-2026-01-01");
```